**From $3.36 to $0.57 a run: the lever behind the drop**

In Anthropic's measurements, a 20-issue triage job on Claude Sonnet 5 cost $3.36 USD a run with caching off and $0.57 USD a run with caching on and no input trimming. The feature responsible is prompt caching. Savings of this kind lower the bill and leave quality alone, which is what Anthropic means by a "free win," and its cost and intelligence guide for the Claude Platform calls prompt caching the biggest one. The guide recommends turning it on for any workload and any model.